**Whether a newly stored version goes out to members**

On an unpinned Plugin, storing a new version normally makes it the version claude.ai serves to the organization's members. A Plugin's served version can be pinned in claude.ai or by calling Update Plugin in the Plugins API, and the Plugin object records that with `served_version_pinned`: true after pinning, false otherwise. Claude Enterprise organizations have the Plugins API; it is unavailable on Claude Console and to organizations with HIPAA readiness enabled.